A contractor hired by a chain of music schools is asked to let parents create accounts straight from the school's connector in Claude. Before quoting a date, he checks what access the job demands.

The feature is sign-up from a connector, part of signing in with Claude (beta). Among its prerequisites are three forms of control:

- The Admin role in a Claude Console organization.
- A homepage on a domain whose control can be proven.
- Control of the authorization endpoint and the login page, which holds even when a vendor hosts them.

He finds that the school owns its domain, but that he lacks the Admin role and that a vendor hosts the login page. He asks the school for the role, and he confirms with the vendor that the school controls both the endpoint and the page.